Rafael leads quality reviews at a hotel reservations center. His reviewers score last week's stereo call recordings and need to quote exact passages, and nobody is waiting for the text in real time.

When transcripts must be generated offline for audits, QA scoring or archival search, the `scribe` skill in the partner-built Zoom plugin for Claude recommends Zoom Scribe's batch mode. It prefers two settings, each under its own condition:

```
word_time_offsets=true
channel_separation=true
```

The first, `word_time_offsets=true`, is preferred when reviewers need precise excerpts. The second, `channel_separation=true`, is preferred for stereo call recordings. Rafael's case meets both conditions, so his developer would turn on both in the batch work that feeds the QA scoring.